**Briefing: "The Thinking Lever" at Code with Claude**

"The Thinking Lever" is a Code with Claude session, listed on claude.com at https://claude.com/code-with-claude/session/tyo-the-thinking-lever. Its subject is the amount of reasoning that Claude does on a task and the choice developers face about that amount.

*The premise.* The session description says that adaptive thinking and effort controls hand developers a new decision. It states that decision as a question: "how much should Claude reason for a given task?" The wording ties the choice to an individual task, and it places the choice with the developer.

*The settings covered.* Two named topics on the agenda concern the amount of reasoning itself. One is thinking budgets and the other is effort levels.

*The tradeoffs covered.* The session also takes up what is exchanged when a developer settles on an amount of reasoning. Its description names three things: cost, latency and quality. In ordinary usage, cost is what the work is charged at, latency is the wait before a response arrives, and quality is how good the result is.

Put together, the listing moves from cause to content. Adaptive thinking and effort controls create the decision, and the session examines it through thinking budgets, effort levels and the three tradeoffs.